**Finding out what you can control in a Claude Code session**

To change the model, adjust permissions, clear context or start a workflow without leaving a Claude Code session, you use a command. The way to discover one is to enter a single `/`, which lists the commands you have access to. Continue with a few letters and the list narrows to matches. If a command you expect is missing from the list, try entering its complete name, because a small number of commands appear in the menu only then.